**Jamf's split AI architecture**

Jamf's AI architecture is split by design into two halves. Claude Enterprise handles broad employee knowledge work through a governed interface. Claude on Amazon Bedrock, where Bedrock is a platform for building generative AI applications and agents at production scale, handles developer-controlled API access for embedded workflows that don't need a human at every step. Anthropic's case study adds that usage-based pricing suits engineering-driven workloads where per-seat licenses don't make economic sense.